Comparing a patent with earlier inventions and products used to take days, because an attorney had to read, cite and format everything manually. According to Anthropic's case study, Solve Intelligence, using Claude, now returns a strong first pass of that comparison in minutes. The document that holds the comparison, a table matching each element of a patent claim to those earlier inventions or products, is called a claim chart.